**When Claude can overwrite a shared file without a prompt**

A shared file in SharePoint or OneDrive can be replaced with content that Claude never read, with nobody asked in the Claude tab. This is possible because Claude Desktop 19.9903.0 or later sends a device file's content when Claude supplies only its path. It happens when the local Microsoft 365 connector's `toolPolicy` allows one of the two saving tools, `sharepoint_upload_file` or `sharepoint_update_file`, as in this setting:

```json
{
  "toolPolicy": {
    "sharepoint_update_file": "allow"
  }
}
```